Give the migration a route that skips any transaction-mode pooler if your self-hosted Claude Managed Agents deployment runs 0.17.0 or an older release. Sending the migration through such a pooler makes the upgrade fail. Each deployment type has its own setting for the direct connection:

| Deployment | Setting |
| --- | --- |
| Kubernetes (server values file) | `migrate.database.url` |
| Docker Compose | `store.migrate_database_url` |